**The four modes of /client-comms-log compared**

In Anthropic's anthropics/claude-for-legal repository, the legal-clinic plugin for law school clinics includes /client-comms-log, a skill that keeps a per-case record of client communications. It is meant for logging a call or client email, for reviewing a communication log, and for answering "what did we tell [client] last time". It works alongside the /client-letter and /status client skills. A flag selects one of four modes:

```
[case-id] [--add (default) | --read | --summary | --patterns]
```

Every mode needs a case ID, which the skill tells Claude to ask for when none is given.

| Mode | What it does | Typical use |
|---|---|---|
| `--add` | Logs a new entry, and runs when no flag is given | After a client contact |
| `--read` | Prints the most recent N entries, 5 by default | Picking up a case mid-semester, or before a client call |
| `--summary` | Produces one paragraph | Feeds /semester-handoff and /status |
| `--patterns` | Scans the log for concerns | Supervision by clinical professors |

The two condensed views answer different questions. The `--summary` paragraph reports the most recent contact, total entries, the common medium, open action items on the student's side and unanswered communications. The `--patterns` scan looks for five concerns: unanswered client calls or emails, missed follow-ups, language or accommodation issues, client tone escalating toward frustration or distress, and long gaps in contact on an active case. Professors who run it across their cases see which students might need support.

Two connections lead out to other skills. When a logged communication establishes a deadline, the skill tells Claude to offer `/legal-clinic:deadlines --add`. When relevant, Claude is to route to `/legal-clinic:semester-handoff` by way of `--summary`.